Checking a dozen law firm websites for client alerts eats a law librarian's afternoon, and he would prefer one stream that gathers them. The Regulatory Source Catalog for the reg-feed-watcher skill, in the regulatory-legal plugin of Anthropic's claude-for-legal repository, lists two aggregators of firm alerts. Lexology (`https://www.lexology.com/account/rss`), owned by LBR, requires a free account and lets him build RSS feeds by topic and jurisdiction. JD Supra (`https://www.jdsupra.com/legal-news/rss-law-feeds.aspx`) needs no authentication and offers multiple feeds by topic, but the catalog describes it as "Broader and noisier than Lexology." If he wants a narrow stream, Lexology's topic and jurisdiction feeds fit; if he would rather skip registration, JD Supra is open. Either way, the catalog treats aggregator items as leads rather than authority, and its URLs were verified as of May 2026.